**How do I tell Anthropic about a bucket in our own cloud account? And does it test the bucket right away?**

Use the Claude API's Create External Storage endpoint, `POST /v1/organizations/external_storage`. It registers a bucket that lives in your organization's own cloud account. The endpoint is in beta, so send `efs-2026-10-01` in the `anthropic-beta` header.

The bucket isn't tested at that point. The new storage is saved with the status `pending_configuration`, meaning it isn't verified yet, and verification happens when the storage is activated. A successful create call therefore doesn't show that the bucket is usable.

```bash
curl https://api.anthropic.com/v1/organizations/external_storage \
    -H 'Content-Type: application/json' \
    -H 'anthropic-beta: efs-2026-10-01' \
    -H "Authorization: Bearer $ANTHROPIC_API_KEY" \
    -d '{
          "provider_config": {
            "account_id": "111122223333",
            "bucket_name": "acme-safety-retention",
            "region": "us-east-1",
            "type": "aws"
          }
        }'
```